# A pending-event queue: state model for a browser executor

One way to organize reporting for Claude's browser use tool (`browser_toolset_20260801`) is to keep a queue of unreported events and empty it into `state_changes`, the side-effect array of the `browser_state` block, as results are built.

**States of a download.** The application assigns a `download_id` at the start. Since downloads are asynchronous and can outlive the triggering call, a download moves from `download_started` to either `download_completed` or `download_failed`, the second also covering cancellation. Every event repeats `download_id` and `url` so that events on separate results can be matched.

**Draining rules.**

1. An event leaves the queue once and is not resent. A download still in progress adds nothing to later results, because `state_changes` records events and is not a list of active downloads.
2. A block holds at most one entry per `download_id`. If a download both started and finished during one call, collapse the pair into `download_completed` alone.
3. A result with `is_error: true` drains nothing. It has no `browser_state` block and must never carry `state_changes`, so download events from the failed call stay queued for the next successful result.
4. Tabs are treated differently after a failure. A tab opened during a failed call never receives a `tab_opened` entry; it becomes visible through the `tabs` inventory of the next successful result.

**Batches.** When one turn contains several browser calls, drain per call rather than per turn: the block belongs on the result of the call during which the change occurred. Successful `new_tab`, `switch_tab`, `close_tab` and `list_tabs` results each need their own block, even if an earlier result in that turn reported identical state.

When the queue is empty, leave `state_changes` out, because an empty array is rejected.